`disableDirectMcpSkills` set to `false` allows skills from MCP servers other than claude.ai connectors in Claude Code, but the location of that `false` matters. An organization with several managed sources has to put it in the highest-ranked one. A `false` for this key in the Windows HKCU registry is ignored. Anthropic doesn't scan these skills, so allow them only for servers you trust.

```json
{
  "disableDirectMcpSkills": false
}
```